**A conversation about steering a dream**

Priya and Tomas maintain a travel-planning agent on Claude Managed Agents. They have access to dreams, a research preview feature on the Claude API that reorganizes an agent's memory store, the place where the agent keeps notes between sessions.

**Tomas:** One memory lists the wrong home airport for a user. I was going to set the dream's `instructions` to "change the airport sentence to say Lisbon."

**Priya:** That will most likely do nothing. The dreaming pipeline is a synthesis pass over its inputs. It doesn't act as an editor on the store's text, so commands aimed at a specific line generally produce no change.

**Tomas:** Then what does a dream give us?

**Priya:** It reads the existing store together with past session transcripts and builds a new store. Duplicates get merged, stale or contradicted entries get replaced by the latest value, and new insights are surfaced.

**Tomas:** And `instructions` is for what, exactly?

**Priya:** High-level guidance. It's optional, and it applies through the whole pipeline: what to read closely, what to merge or drop, how to structure the output. Name a focus area such as seating preferences, say which content to preserve unchanged, or set a convention for the entire store. In C# and Go the field is `Instructions`.

**Tomas:** Suppose the airport is still wrong afterward.

**Priya:** Fix that single memory with the Memory Stores API, directly on the output store. The dream never touches the input store, so we can also review the output and discard it if we dislike it.